Verifying the Access Transparency events of many child organizations does not require a separate API key for each child. On Claude Platform, one key covers them all, provided that it belongs to the parent organization and that the children are enrolled. Each Compliance API request to the transparency log (the signed, append-only event record, currently in beta) names the child whose log it should read. The parameter that carries this choice is `organization_id`, and the credential that accepts it is the parent-organization key.